# A conversation about locking down web access for Claude agents

*An organization admin and a developer who builds on Claude Managed Agents talk through a policy change.*

**Admin:** I'd like a central limit on which sites `web_fetch` can reach. Must every agent be edited?

**Developer:** No. As of October 20, 2026, admins could set allowed or blocked domains for web fetch on the **Capabilities** page of the Claude Console, provided web fetch is on. The same release made `web_fetch` in Managed Agents follow those restrictions.

**Admin:** Would my list replace the ones you already wrote?

**Developer:** Both apply. Each agent's tool can carry an `allowed_domains` or `blocked_domains` list, and a URL has to pass your list and the agent's. That includes a URL the fetch lands on after a redirect.

**Admin:** And search?

**Developer:** It works the same way. The agent receives only the results that your web search domain restrictions and the list on its `web_search` tool both allow. Search was covered earlier than fetch: sessions have followed the **Allow web search** setting since October 6, 2026, and the search domain restrictions since October 14.

**Admin:** Suppose I switch web fetch off altogether. That option arrived on October 20 too.

**Developer:** Warn me first, because our two integrations would react differently. In a Managed Agents session, each `web_fetch` call returns an error result to the agent. Our summarizer uses the Messages API, and there any request that includes the web fetch tool fails with a 400 error.

**Admin:** So the summarizer's requests would fail outright.

**Developer:** Yes, until I remove the web fetch tool from them.